**Test is the number that counts, so a test gain wins, right?**

*I understand that in eval hill-climbing the test-set delta is the real result. My latest tool description edit for a Claude agent lowered train and raised test, with only a couple of reps per case. I assume I lock it in.*

Not yet. Train is the split the analyzer reads while iterating, and test is the held-out split. A round where train falls while test rises is treated as noise when rep counts (the number of repeated runs per case) are low. Run the variant a second time. If train is down and test is up again, the pattern has repeated and you can keep the change. If the second run doesn't show it, don't keep the edit.